**Two teammates, two different testing tools**

Nadia and Ben both want to stop comparing Claude Code output by hand, with a skill on and with it off. Nadia's skill, a `SKILL.md` instruction file, ships in a plugin her company distributes. Ben is polishing a single skill for his own blog drafts and wants to revise it while chatting with Claude.

Two tools automate this baseline comparison, and each person needs a different one.

- **Nadia** uses `claude plugin eval`, meant for a skill that ships in a plugin. It runs each prompt with and without the plugin and scores it with graders.
- **Ben** uses the skill-creator plugin, meant for iterating on a single skill inside a Claude Code conversation. It runs a similar loop with its own `evals/evals.json` format.

They can't swap test files. The two eval formats aren't interchangeable, so Ben's `evals/evals.json` isn't an input for `claude plugin eval`.